**What exactly can I script for project tags in Claude Enterprise? A short list of operations, please.**

Project tags classify your Claude Enterprise organization's usage and cost. On December 10, 2026, the Admin API gained support for managing them, in beta, with three operations:

1. List your tag keys.
2. Add values to a tag key's list.
3. Set the tags on claude.ai projects from your own systems.

A script could list the keys, add a new value to one of them when a team is formed, and then tag that team's claude.ai projects.

Reporting lives in a different API. The same day, the Usage and Cost Analytics API added breakdowns by claude.ai project and project tag, in beta for Claude Enterprise organizations with access to project tags.